An `agent` entry in `multiagent.multiagent_20261001.subagents.enabled.predefined_agents` refers to an agent that a Claude Managed Agents agent can spawn as a session thread. It is part of the `anthropic_beta_agent` resource in the Anthropic Terraform provider (public beta) and has two optional fields. `id` is a String holding the agent ID. `version` is a Number giving the specific agent version to use, and it must be at least 1 if specified. The `researcher` below is another `anthropic_beta_agent` resource.

```terraform
predefined_agents = [
  { agent = { id = anthropic_beta_agent.researcher.id, version = 1 } },
]
```